**After editing a prompt, check the Claude model choice again**

Rewriting your prompt, or altering the inputs and expected answers that you test it on, can shift which Claude model suits the task. An earlier verdict was measured with the old prompt and the old cases, and it may not carry over to the new ones. A change to just one of the two is reason enough to repeat the measurement, which means rerunning the model-selection eval.